A pool service owner opens the supply closet and finds the filter shelf empty for the third time this summer. She doesn't know any command names; she just types, "we keep running out of filters." That phrase is one of the cues for the `restock` skill in Anthropic's Small Business plugin, which includes a router that picks a skill from plain English. The skill is meant to be used when an owner says things like "what do I need to reorder," "am I going to run out," "restock," "we keep running out of filters," "draft a PO for my supplier," or "how much cash is sitting in the warehouse." Each of those calls for what `restock` does: working out sales velocity and stockout dates, drafting purchase orders, or flagging money tied up in stock that isn't selling.